Native Zoom Video SDK packages belong to the 2.5.0 family, while one related release carries the number `0.0.2-beta` and lags substantially behind them. The lagging release is the Unity wrapper for the Zoom Video SDK. This comparison is drawn by the partner-built Zoom plugin for Claude, in the Unity versioning and compatibility reference of its video-sdk skill, which flags the difference as drift to watch. The plugin sits in the anthropics/knowledge-work-plugins repository.